**Q: I have a folder of prompts I've jotted down for all sorts of things. Should I just put all of them on my MCP server?**

Be selective. Prompts defined in an MCP (Model Context Protocol) server should meet three standards: they should be high quality, well-tested, and relevant to the overall purpose of that server.

Relevance rules out most of a general-purpose folder. A server that works with documents is a good home for a "format" prompt that rewrites a document in Markdown, while prompts about unrelated topics don't fit it. Quality and testing come before definition: write the prompt, evaluate it, and only then add it to the server, which in Python is done with the `@mcp.prompt` decorator. Rough notes that you have never evaluated don't yet meet that bar.